**Looking at the IFTTT integration for Claude, which tools are about my saved automations and which ones actually execute something?**

IFTTT calls those automations Applets, and four of the integration's 14 tools work with them: `search_applets`, `get_applet`, `create_applet`, and `enable_applet`. Two other tools handle execution, `run_action` and `run_query`. That pair matches the wording of the IFTTT listing in the Claude marketplace, which says Claude can run actions and query data once IFTTT is connected. The remaining eight tools are `get_user_info`, `get_services`, `search_services`, `get_triggers`, `get_actions`, `get_queries`, `connect_service`, and `geocode`.